**Cutting repeat downloads from a nightly review**

A plugin flagged as `remote` will be flagged again tomorrow and the night after, yet reviewers need not receive its archive each time. A Claude Enterprise security job on the Plugins API can remember which version IDs were reviewed and what their scan result was. Skipping them is safe because a version's files are fixed. A fresh download is called for only when the remembered result no longer matches the version's current `content_scan`.